The holiday gift advisor of an online toy shop should go quiet in January and return next November. The developer looks for a way to shelve it and wonders whether archiving is a reversible pause. In Claude Managed Agents (beta) it is not. An agent is a saved agent configuration that sessions reference, and ArchiveAgent (`POST /v1/agents/{agent_id}/archive`, or `client.beta.agents.archive` in Python) makes it read-only.

Shoppers who are in existing sessions are unaffected, because those sessions continue. New sessions, however, cannot reference the archived agent. There is no unarchive, so archived is the agent's terminal state. For a seasonal break, the shop leaves the agent unarchived and simply stops creating sessions for it. Archiving suits the day the advisor is retired for good. Raw HTTP requests carry `anthropic-beta: managed-agents-2026-04-01`.